"Claude Rearview Roadmap Review: October 2026", an Anthropic webinar listed for Oct 22, 2026, was announced with a demo and a question period in its format. One launch was to get a full live demo showing how it works end to end. The session was also to include 15 minutes of open Q&A.